**Q: We invite outside collaborators to our Claude artifacts by email. I assumed their exports only get logged in their own company's feed. Is that right?**

No. A `claude_artifact_exported` activity in the Compliance API (`GET /v1/compliance/activities`) is recorded in the artifact owner's organization, and it has a field for exactly this case. The boolean `actor_outside_organization` is true when the person who exported belongs to a different organization than the one that owns the artifact. Someone invited to the artifact by email is a typical example.

The field is always present on these activities, so you can read it on every export record. Bear in mind that one export can record more than one activity, and some exports made by an artifact's code are not recorded.